# Worked example: assembling a workshop handout with the Avanquest PDF API Extension

Suppose an instructor has three pieces of material for a workshop: an HTML page with the schedule, an image of a diagram and a text file of notes. The instructor wants a single PDF handout and works in Claude Desktop with the Avanquest PDF API Extension, a Claude marketplace plugin whose tools run through the Avanquest PDF API. The steps below pair each part of the job with a tool from the extension's list.

1. **Turn each piece into a PDF.** The schedule goes through `html_to_pdf`, the diagram through `img_to_pdf` and the notes through `txt_to_pdf`. These three are the extension's tools for converting other formats into PDF.
2. **Combine the results.** The tool `pdf_merge` joins the three PDFs into one file.
3. **Tidy the pages.** If the diagram is sideways, `pdf_rotate` applies. A page that is not wanted comes out with `pdf_delete_pages`, and `pdf_resize` is available for resizing.
4. **Compress the file.** The handout can be passed to `pdf_compress`.
5. **Mark the handout.** A watermark is added with `pdf_add_watermark`.

Some related tools go unused here. Should the instructor later want the handout in separate parts, `pdf_split` is the tool for dividing it. The extension also provides `pdf_password_protect` for setting a password, `pdf_unlock` for unlocking a PDF and `sign_pdf` for signing one.